**Reading an organization's audit trail in Asana**

An organization's audit trail can be read through the Asana REST API as an Enterprise feature. Results stream via the paging field `next_page`, which continues even at moments when there is nothing to return. A request accepts `start_at` and `end_at`, along with `event_type`, `actor_type`, `actor_gid` and `resource_gid`. In the asana-api skill of Anthropic's claude-tag-plugins repository, the call is given as `GET /workspaces/{workspace_gid}/audit_log_events`.